To force a consistent style, a greeting-card generator starts Claude's reply with a few words of its own and turns up the randomness setting. It also lets users edit earlier messages in a thread. After a switch from Claude Haiku 4.5 to Claude Haiku 5.5, requests begin failing with 400 errors.

Each of those habits maps to a breaking change in Claude Haiku 5.5, released October 7, 2026. Writing the opening of the reply is assistant message prefill, which can return a 400 error. The sampling parameters `temperature`, `top_p`, and `top_k` can each do the same. The developer removes the prefill and all three parameters.

The edit feature is the subtler case. A request that sends thinking blocks back after a change to `system`, `tools`, or earlier turns can also return a 400 error, so the edit path needs its own test.